**First Python SDK release with Vertex support**

Working with Google Vertex through Anthropic's Python library became a supported option on 2024-01-23. The release of anthropic-sdk-python that introduced it was 0.11.0. Of the two cloud platform additions in January 2024, Vertex was the earlier one, since the Bedrock SDK for Amazon Bedrock was not included in the Anthropic Python SDK until version 0.14.0 on 2024-01-31.